An equity research analyst opens a template from another team and finds tabs labeled "P&L", "CFS", "Drivers" and "Audit". She isn't sure which one holds the growth inputs and which one flags errors.

The 3-statement-model skill in Anthropic's anthropics/financial-services repository gives Claude a map of common tab names, since templates vary in how they label things:

| Tab names | Contents |
|---|---|
| IS, P&L, Income Statement | Income Statement |
| BS, Balance Sheet | Balance Sheet |
| CF, CFS, Cash Flow | Cash Flow Statement |
| Assumptions, Inputs, Drivers | Driver assumptions and inputs |
| Checks, Audit, Validation | Error-checking dashboard |

By this map, her "P&L" tab is the Income Statement and "CFS" is the Cash Flow Statement. "Drivers" is where assumptions and inputs live, and "Audit" is the error-checking dashboard. The skill presents these as typical contents and has Claude review all tabs before populating.